**Worked Example: Revising a Draft Corp Dev Tear Sheet**

Suppose a draft acquisition-target profile is checked against the Corporate Development (Corp Dev) template of the tear-sheet skill in the S&P Global plugin (anthropics/financial-services repository). The hypothetical draft has three problems.

**Problem 1: the open questions.** The open-questions bullet is meant to list what a corp dev team must diligence before bidding. The draft asks "How defensible is X?" and "What is the long-term market opportunity?" The template names both as bad examples: they are open-ended and strategic, which makes them analyst questions instead of diligence items. The revision replaces them with concrete, actionable items of the kind the template lists:

- outstanding litigation
- IP ownership structure
- customer contract transferability
- change-of-control provisions in key contracts
- regulatory approval timeline and jurisdictions
- key-person retention risk, especially for founders/CTOs

**Problem 2: a Management Team table.** The draft lists executives by name, and the revision deletes the table. The template tells Claude not to include one, for two reasons. None of the S&P Global tools returns executive data (Data Integrity Rule 10 of the skill), and names recalled from training data will be stale. Retention risk for founders or CTOs still belongs among the open questions, where it is a matter to diligence.

**Problem 3: selling language.** Several sentences promote the target. The template asks for an analytical and evaluative tone and states the reason directly: "This isn't a pitch — it's an assessment." The revision rewrites those sentences so that they evaluate the company.